Creating a Developer API key, the secret that lets code call the Claude API, is a four-step job:

1. Sign in to the Claude Console at platform.claude.com, or create an account.
2. Open the API keys page, `platform.claude.com/keys/api-keys`.
3. Click **Create key** (then **Somewhere else**, if other ways to connect are offered first), name the key, and set **Expires**, **Linked account** and **Scope**.
4. Copy the key, which is shown in full only once, and store it safely.

Your role must allow key creation.